A head of operations is tempted to tell every department to invent its own agent workflows and see what works, without collecting data on what the agents do. Evan Magnussen, platform engineering manager at Garner Health, warned against that combination when discussing Claude Code's auto mode, in which a classifier evaluates each action instead of a person approving every command. In Anthropic's August 7, 2026 article "Running auto mode in production," he said: "If we were to say, everyone go build your own workflows, and we have no telemetry, that would be very dangerous." He contrasted that with Garner's setup: "Because we have the telemetry, because we've built out workflows that are relatively standard, we have much more confidence." Garner's standardized software development lifecycle runs as a plugin of standardized skills.